**Q: I've written a `TracingMiddleware` class. Where do I plug it in so the Anthropic PHP client applies it to all HTTP requests?**

Put it in the `middleware` request option when you construct the client. The class implements `Anthropic\Middleware`, whose `handle()` method uses the request and response types from `Psr\Http\Message`:

```php
use Anthropic\Middleware;
use Psr\Http\Message\RequestInterface;
use Psr\Http\Message\ResponseInterface;

final class TracingMiddleware implements Middleware
{
    public function handle(RequestInterface $request, \Closure $next): ResponseInterface
    {
        return $next($request->withHeader('x-trace-id', bin2hex(random_bytes(8))));
    }
}

$client = new Client(requestOptions: ['middleware' => [new TracingMiddleware()]]);
```

Here `$next` runs the rest of the chain and sends the request. The Anthropic PHP SDK accepts plain callables in the same option, as long as they take the request and `$next`.